Creating and populating accordion menus in a DevExpress WinForms application involves the AccordionControl, whose class is `DevExpress.XtraBars.Navigation.AccordionControl` and whose NuGet package is `DevExpress.Win.Navigation`. DevExpress's Dx Winforms plugin, available in the Claude marketplace, includes a skill devoted to this control and to that menu work. That skill is named `devexpress-winforms-accordion`.